A dog groomer pays for the entry-level plan of her customer-management tool and wants a month of posts lined up, but she can't find any way to schedule them there. Anthropic's small-business plugin, in the knowledge-work-plugins repository, covers this case in the worked example for its social-content-engine skill. The example follows Okonkwo Mechanical, a made-up HVAC company whose owner is on HubSpot Starter. That plan has no social scheduling, so the skill takes what it calls the CSV path: it hands over a spreadsheet-style file, `content-calendar-july.csv`, carrying the same dates, captions and images as the planned calendar. The owner then imports that file into Buffer or Later. In the example, Claude introduces it this way:

```
Your HubSpot plan doesn't include social scheduling, so here's a CSV you can
import into Buffer or Later — same dates, captions, and images:

  content-calendar-july.csv
```